# Handover scenario: a consultant's Claude Code conversation changes organizations

A consultant starts a Claude Code conversation under a client's organization, then tries to continue it a week later with her own firm's key. Two separate mechanisms can affect her.

**Access to the conversation.** In Claude Code and the Claude Agent SDK, continuing a conversation from another organization can return a 403 error, on any model. She needs a credential from the client's organization. Her first move is to unset her firm's key or token, because a key or token from another organization can override her other credentials. What she uses next depends on where she works:

| Situation | Credential |
| --- | --- |
| Her own machine | Sign in to the client's organization |
| A workload such as a CI job or a server | The client's Workload Identity Federation settings |
| No sign-in or federation settings for the client | One of the client's Developer API keys |
| No access to the client's organization | None applies; start a new conversation |

**Use of earlier reasoning.** Under preserved thinking, thinking blocks (reasoning sent back from earlier turns) from Claude Fable 5.2, Mythos 5.2, Opus 5.6, Sonnet 5.6, Sonnet 5.5 and Haiku 5.5 work only in the account that produced them or a linked one. In any other account the API drops them, doesn't bill them and doesn't fail the request.

"Account" varies by platform. It is the organization on the Claude API, Claude Platform on AWS, Claude Models on Google Cloud (Anthropic managed) and Microsoft Foundry. On Amazon Bedrock it is the AWS account, and on Claude Models on Google Cloud (Google managed) it is the Google Cloud project.